**Preparing third-party text for an async tool result**

Preparation of third-party text for Claude's async tools (Messages API calls whose results arrive later) has two steps, both done by application code. First, `<` becomes `&lt;` and `>` becomes `&gt;`. Second, the result gains a note on where the text came from.

```python
# Application code (Python)
safe = body.replace("<", "&lt;").replace(">", "&gt;")
result_text = "Body of an email from an outside sender:\n" + safe
```

Text that Claude must see exactly, such as source code that it edits, isn't escaped. Prompt injection remains possible after both steps.